**Are better PHPDoc types a breaking change?**

Suppose an update to the Anthropic PHP SDK, the PHP library for the Claude API, improves the type definitions in its PHPDoc comments. The package does not class that improvement as breaking. These PHPDoc types are non-runtime definitions, and improving them is treated as a non-breaking change. The versioning scheme within which this rule sits is semantic versioning, known as SemVer.